Lucía knows her tool text is too short, but she stalls on what to add. She builds a course-advising assistant for a community college on the Claude Messages API, and her course lookup is described as "Course info."

The `description` in a tool definition is plain text that Claude reads when deciding whether to call the tool. A good one covers four things:

1. What the tool does
2. When to use it, and when not to
3. What each parameter means
4. What it doesn't return

Working down that list gives her this:

```text
Returns the schedule, instructor, and credit count for a single
course. Use this only when a student names a specific course, not
for general questions about degree programs. The course_code
parameter is the catalog code, such as BIO-101. This tool does not
return tuition costs or seat availability.
```

Each sentence answers one item on the list.